"Can the call sit in a panel next to the property photos, or does it have to fill the screen?" Adaeze, who manages a real estate agency's web product, put that question to her developer before virtual viewings were built.

Both layouts exist in the Zoom Meeting SDK for web, according to the Zoom plugin's `build-zoom-meeting-sdk-app` skill. Component View is an extractable, customizable UI that embeds the meeting in a div, an ordinary container element on the page. Client View is the full-page Zoom UI experience.

A panel beside the photos calls for Component View. The choice also decides how the SDK is loaded: the npm package `@zoom/meetingsdk` provides `ZoomMtgEmbedded` for Component View with a promise-based API, while the CDN script provides `ZoomMtg` for Client View with callbacks.